**`claude_code.tool.execution` as a parent span**

`claude_code.tool.execution` records a tool's execution in Claude Code's beta traces, and it can hold nested work. When the Agent tool, or the legacy Task tool, spawns a subagent, the subagent's API spans (`claude_code.llm_request`) and tool spans (`claude_code.tool`) nest under the execution span of that tool call. In Code Mode, calls from code nest under the `REPL` tool's `claude_code.tool.execution` span.